Settings > Privacy in Claude holds a log of the chats a user has shared. On that page, the Your data section includes an entry called Shared chats with a "Manage" button next to it. Clicking "Manage" opens the log, where the user can review previously shared conversations in one place.